**Q: I'm new to administering Claude Code. How do I actually fill in `allowedAdminConsoleOrgUUIDs`? I see two IDs in the console and don't know which one to use.**

Start by turning on sign-in from Claude Code in the Enterprise Admin Console. Then open **Organization settings > Organization and access** and copy the value labeled **Organization ID**. The **Parent organization ID** shown there is the wrong one. Add the ID to the computer's managed settings as an array, even when it's the only entry:

```json
{
  "allowedAdminConsoleOrgUUIDs": ["xxxxxxxx-xxxx-xxxx-xxxx-xxxxxxxxxxxx"]
}
```

This setting is meant for computers where developers need `ANTHROPIC_API_KEY`, `ANTHROPIC_AUTH_TOKEN`, or `apiKeyHelper`, and it works on Claude Code 2.1.336 or later. Remove `forceLoginOrgUUID` and `forceLoginMethod` from the same managed settings.